# Who holds the MCP connection: Anthropic's API or your process

The Model Context Protocol (MCP) lets a server offer tools, prompts and resources to an application. Claude Platform supports two arrangements, and they differ in who connects to the server.

**The API connects.** With the MCP connector, a beta feature of the Messages API, you list each server in the `mcp_servers` parameter, add a matching `mcp_toolset` in `tools`, and write no MCP client. This fits when the server is remote, can be reached by URL, and tools are all you need from it. If the server requires OAuth, obtain an access token first and place it in that server's entry:

```json
{
  "mcp_servers": [
    {
      "type": "url",
      "url": "https://example-server.modelcontextprotocol.io/sse",
      "name": "authenticated-server",
      "authorization_token": "YOUR_ACCESS_TOKEN_HERE"
    }
  ]
}
```

The MCP specification covers the OAuth flow in detail in its Authorization section.

**Your process connects.** Local servers (such as stdio servers), MCP prompts, MCP resources, or a wish for more control over the connection with the base SDK all call for an MCP client of your own. That client, built with the MCP SDK for your language, returns MCP types, while the Claude API expects its own types. The Anthropic SDK's client-side MCP helpers are functions that convert between the two, so you don't write that translation by hand.

One language has only the first arrangement built in. The Anthropic Rust SDK ships no client-side MCP helpers, and a Rust application that wants a remote server's tools sets `mcp_servers`.